A reviewer on a migration project reads a ported file whose footer claims one unfinished item, yet he spots two markers in the code. Anthropic's Claude Code Migration Kit guards against this in its survey build prompt, `05-survey-build.md`, with a post-write check for fixers, the agents that patch build errors. After writing a file, a fixer runs:

```
grep -c 'TODO(port)' <file>
```

The count must equal the `todos=` value in the file's PORT STATUS trailer. The prompt tells fixers to recount mechanically and never to narrate. The check exists because an earlier run, Run 3, shipped a trailer claiming todos=1 where grep said 2. In the prompt's words, "the grep is the receipt, the trailer is the claim," so when the two disagree, he trusts the grep count.